**My request hook blocks DELETE, so why could a delete still get through on the server?**

A server can route on the method or path named in an override header such as `X-HTTP-Method-Override` or `X-Original-URL` instead of the request line. A request hook, the executable the self-hosted Agent Proxy runs to pass, block, or answer requests, would then be checking the wrong value.

If a hook rule matches on method or path, strip the override headers that the server honors. Do the same if a Claude Tag bundle has method or path limits. For example, put these names in the comma-separated `SELF_HOSTED_AGENT_PROXY_STRIP_HEADERS` list:

```
X-HTTP-Method*,X-Method-Override,X-Original-*,X-Rewrite-URL
```

Set the variable in the proxy's systemd service file or pod spec, then restart the proxy.